**Where do array length limits go in a Ruby model?**

*Using structured outputs through the Anthropic Ruby SDK. I want a list of 3 to 5 items, and I assumed the limits go inside `Anthropic::ArrayOf[...]` alongside the element type. Correct?*

Not quite. `Anthropic::ArrayOf[T]` defines a typed array, where `T` is the element type. The array-level constraints, `min_items:` and `max_items:`, don't belong on `ArrayOf`. Pass them as keywords to the `required` or `optional` call that declares the field:

```ruby
class FamousNumber < Anthropic::BaseModel
  required :value, Float
end

class Output < Anthropic::BaseModel
  required :numbers, Anthropic::ArrayOf[FamousNumber], min_items: 3, max_items: 5
end
```

Notice that the bracket closes right after `FamousNumber`. The two length keywords follow the comma as arguments of `required`, and an `optional` array field takes them in the same position.